Ravi estimates jobs for a house-painting crew, and his coworkers keep texting him room dimensions so that he can work out how much paint to buy. He wishes he could hand them a small tool of his own making and stop doing the sums one message at a time.

The Claude feature to learn is custom artifacts, which let people build and share tools in Claude. Both halves matter to Ravi, since he needs to make the tool and then get it to his crew. Claude Academy has a tutorial on this subject, titled "Build and share tools in Claude with custom artifacts." It takes 9 minutes and is listed under "Learn more" on the Academy's page for Claude.